**Seeing which names each MCP tunnel host's certificate carries**

To confirm that every Docker Compose host has a certificate for the right domain, look at the names host by host. This is part of correcting a domain or ID on a Claude Enterprise MCP tunnel where you supplied the server certificate (release 3.0.0 or later for a research preview tunnel). The regular certificate check is still required, and a failed check means renewing the certificate for the correct domain. The names come from `openssl`, run in each host's deployment directory:

```bash
sudo openssl x509 -in data/tls.crt -noout -ext subjectAltName
```